The response parser in a knitting-pattern assistant was written to look for Claude's text and, when thinking is on, its thinking. Now that the app asks Claude to condense long chats, the developer needs to know what shape to expect from that call.

On-demand compaction, a Claude API beta enabled by the `compact-2026-09-04` header, returns a narrow response. Its `stop_reason` is `"compaction"`, and `content` is an array of exactly one item, a block with `"type": "compaction"`. Neither a reply nor thinking accompanies it. The relevant fields look like this, with the summary text shortened:

```json
{
  "content": [
    {
      "type": "compaction",
      "content": "Summary of the conversation: ...",
      "signature": "EuYBCkQY..."
    }
  ],
  "stop_reason": "compaction"
}
```

The parser can branch on that stop reason and store the block unchanged for later requests.